**Q: How many tools does the SNOMED CT Terminology connector give Claude in total, and are they all named `snomed_` or `snowstorm_` something?**

The SNOMED CT Terminology connector, built by SNOMED International to give Claude access to the SNOMED CT clinical terminology, has 15 tools. Eleven use one of those two prefixes: seven begin with `snomed_` and four begin with `snowstorm_`. The remaining four use neither prefix:

```
fhir_metadata
list_terminologies
server_capabilities
server_health
```

All 15 tools are read-only, and the connector never modifies terminology data.